**`workspace_id`, `inference_geo`, `service_tier`, and `amount` after migration**

`workspace_id` for a Claude Console organization's default workspace is its real ID in the Usage and Cost Analytics API (beta); the legacy Usage and Cost API returned `null`. `inference_geo` and `service_tier` are `null` on usage with no geo or tier, replacing `"not_available"` and `"standard"`, though `inference_geos[]=not_available` still matches rows with no inference geo. On cost rows, `service_tier` is the actual tier rather than only `standard` or `batch`. `amount` has six decimal places, such as `"123.450000"` instead of `"123.45"`, and `list_amount` is added.